**Claude on Bedrock from PHP?**

*PHP shop. Minimal Bedrock example please, and what changes for the US endpoint?*

Anthropic's PHP SDK creates the Amazon Bedrock client with `Bedrock\Client::fromEnvironment()`. This call reaches Claude Opus 4.6 through the global endpoint on `bedrock-runtime`, which routes dynamically to regions with capacity:

```php
<?php

use Anthropic\Bedrock;

$client = Bedrock\Client::fromEnvironment();

$message = $client->messages->create(
    maxTokens: 256,
    messages: [
        ['role' => 'user', 'content' => 'Hello, world']
    ],
    model: 'global.anthropic.claude-opus-4-6-v1',
);
```

For the US regional endpoint (CRIS), change the `model` argument to `'us.anthropic.claude-opus-4-6-v1'` and send the request to a region that `us.` covers, such as `us-west-2`. Since models numbered 4.6 or lower don't support API version `2026-10-21` on Bedrock, use an SDK release from before that version became the default.